**One check to make before inviting a customer to pay through their own organization**

Find out whether the usage in question must have HIPAA, FERPA, or customer-managed encryption key coverage. If it must, don't let that customer pay for it through their Claude organization. Requests billed this way run in your organization, and they receive nothing from the customer's IP allowlist, customer-managed encryption keys (CMEK), business associate agreement (BAA), or zero data retention (ZDR). This is how Linked billing works, the Claude Platform OAuth beta in which an app marks Claude API requests for a linked customer to pay.